Marcus is preparing a payment run and has a Claude API invoice with two different figures near the bottom. One is the total and the other is slightly lower. He needs to know which number to enter in the bank transfer.

The figure to use is "Amount due." On a Claude API invoice, it equals the invoice total minus any applied balance, which is an existing account balance that was automatically put toward the invoice. If the total were $200.00 and $15.00 of credit had been applied, the amount due would be $185.00. For organizations with a payment method on file, the amount due is what gets charged. For organizations that pay by bank transfer, like Marcus's, it is what they pay. He should enter it to the cent, since bank transfers must match exactly.